**`MAX_TOOL_TURNS` as a stopping condition**

`MAX_TOOL_TURNS` is one of two conditions that end the tool cycle in the Ruby client from the Model Context Protocol (MCP) tutorial "Build an MCP client". The cycle consists of Claude choosing tools, the client executing them, and the client returning the results. It repeats until either Claude answers without a tool call or the number of turns reaches `MAX_TOOL_TURNS`. Once the cycle ends, the client displays the natural language response to the user.